A résumé-polishing service offers Claude Opus 5 on its basic plan and Claude Opus 5.6 on its premium plan, both through the Claude API. Its code trims old drafts from the history. Premium chats fail with a 400 error, basic chats don't, and the developer wants to know where the line falls.

The failure comes from the prefix check, which verifies that `system`, `tools`, and earlier messages haven't changed since Claude produced a thinking block. It runs on the Claude API and on some cloud platforms. Two conditions must hold: a model with preserved thinking produced the block, and the request goes to a model with preserved thinking.

Claude Opus 5.6 has preserved thinking, so its blocks are checked on premium requests. On the Claude API, other models such as Claude Opus 5 don't run the check, and blocks they produced aren't covered by it.